**We run a busy support bot on the Claude Messages API that gets a request every 20 or 30 seconds. A colleague says to set every cache to one hour "to be safe." Good idea?**

Not for that traffic pattern. Prompt caching lets the API resume from a stored prompt prefix, and entries live 5 minutes by default. When a prompt goes out more often than every 5 minutes, as your bot's system prompt does, the 5-minute cache keeps refreshing at no additional charge. The 1-hour duration comes at additional cost, so keep the default:

```json
"cache_control": {"type": "ephemeral"}
```

Adding `"ttl": "1h"` is meant for prompts that are reused less often than every 5 minutes but more often than every hour.